**The testing-strategy skill**

The testing-strategy skill belongs to the Engineering plugin in Anthropic's GitHub repository anthropics/knowledge-work-plugins, where it is defined in the file `engineering/skills/testing-strategy/SKILL.md`. Its job is to design test strategies and test plans, and its opening instruction reads: "Design effective testing strategies balancing coverage, speed, and maintenance." The Engineering plugin that contains it is a software engineering plugin designed primarily for Cowork, Anthropic's agentic desktop application, and it also works in Claude Code.